Outbound traffic at Hannah's company passes through a proxy that inspects TLS. The runner she launches exits at startup with `RegisterRunner failed:` and `self signed certificate in certificate chain`.

Hannah is deploying a Claude Code self-hosted environment (public beta on Team and Enterprise plans), where runners inside the network execute cloud sessions. The error means that the runner doesn't trust the certificate authority (CA) behind the certificate it received. She sets `NODE_EXTRA_CA_CERTS` in the runner's environment to a PEM file containing the proxy's root CA, here with an example path:

```bash
export NODE_EXTRA_CA_CERTS=/etc/ssl/proxy-root-ca.pem
```

Sessions inherit the variable, so she doesn't set it again for them. Git doesn't read it, though. For clones that go through the same proxy, Hannah also sets `GIT_SSL_CAINFO`.